**Trying a Claude Code mod without installing it**

While developing a mod, a Claude Code plugin whose hooks module handles events, you can run it straight from its folder. Nothing gets installed, and the mod is loaded just for the session you are starting. Point Claude Code (v2.1.287 or later for mods) at the folder with the `--plugin-dir` flag when launching it from the shell:

```bash
# Loads first-mod for this session only
claude --plugin-dir ./first-mod
```